**Q: Just cloned Claude Cookbooks. What do I run to get it working?**

The Quick Start in the CLAUDE.md file of anthropics/claude-cookbooks has three steps: install the dependencies, install the pre-commit hooks, and set up your API key.

```bash
# Install dependencies
uv sync --all-extras

# Install pre-commit hooks
uv run pre-commit install

# Set up API key
cp .env.example .env
# Edit .env and add your ANTHROPIC_API_KEY
```

The first two commands go through uv. The hooks installed in the second step validate formatting and notebook structure. The third command only copies the example file, so you still have to open `.env` and add your `ANTHROPIC_API_KEY` yourself. The repository's rules say never to commit `.env` files.